**Finding the RBAC roles for a connector**

Given a connector ID, an organization's role-based access control (RBAC) roles for that connector come from GET /v1/organizations/connectors/{connector_id}/rbac_roles. The Anthropic Python SDK delivers the response as `BetaConnectorRBACRole` items inside a `SyncPageCursor`. The call is nested under the connectors resource in the SDK's beta namespace, on a sub-resource named `rbac_roles`, and its full signature on the SDK client `client` is `client.beta.organization.connectors.rbac_roles.list(connector_id, **params)`.

```python
connector_roles = client.beta.organization.connectors.rbac_roles.list(connector_id)
```